Review by the customer's own team isn't possible for Claude requests submitted through the Batch API in a workspace on Enterprise Frontier Safeguards (EFS), the Zero Data Retention beta, assuming the organization is one that can run batches there. The cause is a missing record: batches don't yield a readable copy of the prompt and its response. EFS calls that readable copy a Transcript.